A release manager is about to approve a Windows app with built-in video meetings and wants a list to tick off first. The Zoom plugin in Anthropic's knowledge-work-plugins GitHub repository offers a deployment checklist for Zoom Windows Meeting SDK apps, based on v6.7.2.26830:

1. Copy the SDK DLLs from `\bin` to the app directory.
2. Copy the Microsoft Visual C++ (VC++) runtime DLLs that match the app's architecture.
3. For x64 or ARM64, remove the `bin/aomhost` directory.
4. For x86, copy the runtime DLLs to both `bin` and `bin/aomhost`.
5. Exclude the protected SDK files, such as `CptHost.exe` and `zzhost.dll`, from code signing, because re-signing them causes Error 105035.
6. Test on a clean machine without Visual Studio installed.
7. Include `cptinstall.exe -uninstall` in the upgrade process.

The last step lets users of an older package keep using the share function normally.